The Model Safety Disclosure Program is where Anthropic directs model safety findings that its bug bounty does not cover. Anthropic's Model Safety Bug Bounty Program is scoped only to biological jailbreaks of the Constitutional Classifiers. A jailbreak on any other topic should therefore be submitted to the Model Safety Disclosure Program, and so should any other model safety issue that lies outside the bounty's scope.